A product manager proposes having a cheap model check in with a smarter one across three apps: a trivia bot that answers one question at a time, a chat client where users select their model from a dropdown, and a theorem-proving assistant in which every step is hard.

Claude Platform's advisor tool (beta, header `advisor-tool-2026-03-01`) does let a faster executor model consult a higher-intelligence advisor model, but all three apps are weaker fits. The trivia bot is single-turn Q&A, so there is nothing to plan. The chat client is a pure pass-through model picker, where users already choose their own tradeoff between cost and quality. The proof assistant needs the advisor model's full capability on every turn.

The tool suits long-horizon agentic work instead, such as coding agents, computer use and multistep research, where most turns are mechanical and the plan matters greatly.